Authenticating to the Claude API does not always involve holding a key. Anthropic offers authentication methods that use no key, so some integrations can call Claude without creating one. For integrations that do take the key-based path, the secret they use to call Claude is the Developer API key, made in the Claude Console.